A company whose brand materials are spread over Confluence, Google Drive, Box, SharePoint, Slack, Gong and Granola may want AI-generated text checked against the way it really communicates. That takes a search of those platforms, a set of brand guidelines that a language model can follow, and validation of generated content against the result. By its README's account, the Claude Cowork plugin that does these three things, producing enforceable guardrails, is Brand Voice from Tribe AI.